A client that no longer wants the result of an in-flight MCP request needs a way to abandon it, and the method depends on the transport. Closing the request's response stream is how it is done over Streamable HTTP. Over stdio, the client instead sends the notification `notifications/cancelled`. Both are transport-specific signals for cancellation, whose protocol-level rules in Model Context Protocol revision 2026-07-28 do not change between transports.